With a filled-in workflow planning template in hand, a nonprofit still has to learn which parts of its process Claude can improve. In Claude.ai the user shares the answers and asks how Claude would handle each challenge, what a practical workflow looks like step by step, and which templates or examples are required. The request also asks which features matter most among Extended Thinking, file creation and MCP connections (direct links to outside tools). Claude Academy's workflow improvement planner labels this follow-up "Get solution recommendations."